**Q: We have a lot of emergency service locations to load into Zoom Phone. I seem to remember the bulk add lives on its own path, outside `/phone/locations`. Am I remembering correctly?**

You are. The Zoom Phone API batch-adds emergency service locations through a separate path, with operation ID `batchAddLocations`:

```
POST /phone/batch_locations
```

The Phone reference in the partner-built Zoom plugin for Claude (anthropics/knowledge-work-plugins) lists it under the Emergency Service Locations tag with the summary "Batch add emergency service locations". By contrast, POST `/phone/locations` (`addLocation`) is summarized as "Add an emergency service location", in the singular. Both paths sit on the base URL `https://api.zoom.us/v2`.